**What to save before contacting support about a fallback**

After checking the list of models that ran and the permitted fallback models, a developer may still be unable to explain a result from server-side fallback on the Claude API, the beta turned on through the `fallbacks` field. Perhaps a refusal came back with no retry, or a surprising model answered. The next step is to ask support for help. Keep two things from the affected call and include them in the message: its request ID and the `stop_details` from its response.